**Q: Does my agent loop need an HTTP handler for Claude's web fetch calls?**

No. Web fetch is a server tool, which means the API fetches the content during the request and inserts the results into the conversation. You execute nothing and send no `tool_result` for it.

Your loop should still expect one special case. When Claude calls web fetch and one of your client tools in the same group of parallel tool calls, the API returns `stop_reason: "tool_use"` before that fetch has run. Run your client tools and send back their `tool_result` blocks as usual. The API then performs the pending fetch itself.